**Keeping each tool call's fragments together in Python**

Collecting streamed Claude tool input by hand in the Anthropic Python SDK means storing every fragment with the block it belongs to and parsing only tool blocks. The loop below does so for `stream`, the object yielded by `with client.messages.stream(...) as stream`. The parse catches `json.JSONDecodeError` since fine-grained tool streaming sends unvalidated input. What ties the steps together is a `dict[int, str]` keyed by `event.index`, named `tool_inputs`.

```python
import json

tool_inputs: dict[int, str] = {}

for event in stream:
    if event.type == "content_block_start" and event.content_block.type == "tool_use":
        tool_inputs[event.index] = ""
    elif event.type == "content_block_delta" and event.delta.type == "input_json_delta":
        tool_inputs[event.index] += event.delta.partial_json
    elif event.type == "content_block_stop" and event.index in tool_inputs:
        try:
            print(json.loads(tool_inputs[event.index]))
        except json.JSONDecodeError:
            print("Unparseable:", tool_inputs[event.index])
```